For training new dispatchers, a taxi fleet's software team wants practice runs of its dispatch assistant that are cut off from the live ride system. The assistant reaches that system through an MCP server, so the developer clears the server list for practice sessions and receives a 400.

Claude Managed Agents rejects this because the agent's `tools` still contains an `mcp_toolset` entry referencing the server being removed. With `agent_with_overrides`, the form that changes configuration for one session, both edits go in the same request: override `tools` with a list that drops those entries, and clear `mcp_servers`. In the Python SDK:

```python
session = client.beta.sessions.create(
    agent={
        "type": "agent_with_overrides",
        "id": agent.id,
        "tools": tools_without_mcp_toolset,
        "mcp_servers": [],
    },
    environment_id=environment_id,
)
```

The `tools` value is a full replacement, so `tools_without_mcp_toolset` must name every other tool the practice session needs.